# Multiple sessions in MCP Inspector load testing

An MCP Inspector load run sends all of its calls over one connection unless told otherwise. Such a run shows how a server handles concurrent requests within a single session. Some behavior only emerges across sessions: per-session state, the cost of setting up a session, connection limits and contention. The flag `--load-connections <n>` exposes it by opening `n` independent connections, each with the same transport, headers and OAuth.

The flag applies to HTTP and SSE servers only. A stdio connection spawns its own server process, so several of them would test isolated servers. Requesting more than one connection over stdio exits `1` with `load_flag_conflict`.

Adding connections does not multiply the load. `--load-concurrency` (calls in flight) and `--load-rate` (calls started per second) remain totals for the whole run. Workers are divided among the connections as evenly as the counts allow, which means `--load-connections` cannot be larger than `--load-concurrency`.

All connections open before the clock starts. Setup time therefore stays out of call latency and is reported on its own in `connections.connectMs`.

When some connections fail to open, the run carries on with the ones that succeeded. The failures are not call errors and never enter `errors` or `errorRate`. They appear in the summary's `connections` block:

```json
"connections": {
  "requested": 50,
  "opened": 48,
  "failed": 2,
  "connectMs": { "min": 8.2, "mean": 21.7, "p50": 19.4, "p90": 33.0, "p95": 38.1, "p99": 41.8, "p999": 41.8, "max": 41.8 },
  "errorMessages": [{ "message": "Too many sessions", "count": 2 }]
}
```

In this example, 48 of 50 connections opened, and the two refusals are recorded with their message.